**My handler for Anthropic organization webhooks updates several systems before replying. Takes maybe 20 seconds. Problem?**

Yes, that is too slow. With organization webhooks (beta on the Claude API), your receiver has 5 seconds to answer with a success status. Any `2xx` code is accepted. A status outside that range counts as a failed attempt, and so does getting no response in time.

Reorder the handler so that the reply goes out first: verify the signature, return `2xx` inside the 5-second window, and run the slow updates afterward. Failed attempts matter because Anthropic retries only a few times before dropping the event, and an endpoint whose deliveries keep failing gets disabled.